At a regional insurance office, Hannah maintains an older desktop program built on .NET Framework and a newer service built on .NET Core. Each one is organized as a solution containing several projects. She doubts that a single Claude Code add-on could help with both codebases.

The C# LSP plugin, a C# language server integration for Claude Code, supports .NET Core, .NET Framework and multi-project solutions. A multi-project solution is one that groups more than one project together, which describes both of Hannah's codebases. The same plugin therefore covers her older and newer work. Setup is separate from those supported project types: she needs .NET SDK 6.0 or later, the plugin itself, and the csharp-ls language server, which installs with `dotnet tool install --global csharp-ls` or `brew install csharp-ls`.